A contract attorney covering for a colleague on leave notices that a drafted email to an outside firm asks about an outdated question. She needs to know where the drafting pulls its information so she can correct it at the origin.

The oc-status skill in the litigation-legal plugin (Anthropic's GitHub repository anthropics/claude-for-legal) loads four files under `~/.claude/plugins/config/claude-for-legal/litigation-legal/`:

- `matters/_log.yaml` supplies filtering and fields.
- `matters/[slug]/matter.md` holds the matter's current posture and open questions.
- `matters/[slug]/history.md` lists recent events, which inform what to ask about.
- `CLAUDE.md` sets the outside counsel directive style, the signer's name and email, and the budget posture.

Here `[slug]` is the identifier of an individual matter. Since open questions come from `matter.md`, that is the file she should check for the stale item.